Code that never sets the effort parameter gets a different effort level after an Opus upgrade on the Claude API. Effort steers adaptive thinking, the mode where the model chooses how much to think. The default is `high` when the request names Claude Opus 4.7, whose thinking mode is adaptive. It drops to `medium` on the model whose adaptive thinking is always on, Claude Opus 5.6.